**`--pids-limit` and `pids_limit` for Claude Code runners on Docker**

`--pids-limit` is the Docker option that sets `pids.max`, the file holding a cgroup's process limit, for a container that runs a Claude Code self-hosted runner. In a Compose file, the equivalent key is `pids_limit`. Either form applies to one container, and the number counts threads in addition to processes. The runner is the process that executes Claude Code cloud sessions on your own infrastructure as part of a self-hosted environment, a feature in public beta on Team and Enterprise plans.